The `params` object is where Anthropic's algorithmic-art skill (anthropics/skills repository) has Claude hold a sketch's tunable values. It always includes `seed` for reproducibility, along with colors and parameters that control the particular algorithm. The skill says to design parameters around the properties the system needs to be tunable, not around "pattern types".

```javascript
let params = {
  seed: 12345,  // Always include seed for reproducibility
  // colors
  // Add parameters that control YOUR algorithm:
  // - Quantities (how many?)
  // - Scales (how big? how fast?)
  // - Probabilities (how likely?)
  // - Ratios (what proportions?)
  // - Angles (what direction?)
  // - Thresholds (when does behavior change?)
};
```